To keep a small serverless function lean, the developer of an auction-site title checker skips the Anthropic SDK and posts to the Claude API directly from Python. He needs the complete header set, including whatever links each request to the monitoring step that the function is running.

The request starts from three headers: `x-api-key`, read from the `ANTHROPIC_API_KEY` environment variable, `anthropic-version` set to `2026-10-21`, and `content-type` set to `application/json`. OpenTelemetry's propagator supplies the fourth. Calling `inject` on the dict adds `traceparent`, which carries the trace context of the active span (the operation currently being recorded) so that API spans connect to his own trace.

```python
import os

from opentelemetry.trace.propagation.tracecontext import TraceContextTextMapPropagator

headers = {
    "x-api-key": os.environ["ANTHROPIC_API_KEY"],
    "anthropic-version": "2026-10-21",
    "content-type": "application/json",
}
TraceContextTextMapPropagator().inject(headers)
```

He runs this while his own span is active and then passes `headers` to his HTTP client.